**Q: I'm new to Zoom development and keep seeing "Meeting SDK" mentioned. What does it actually do, and is it just for websites?**

According to the `build-zoom-meeting-sdk-app` skill in the Zoom plugin for Claude (found in Anthropic's repository anthropics/knowledge-work-plugins), the Zoom Meeting SDK embeds the full Zoom meeting experience into your own integration. It covers more than websites: the skill names four kinds of integration, which are web, mobile, desktop and headless.

The skill also notes that, for the web, the Meeting SDK uses Zoom's UI as the base with customization on top, unlike Zoom's Video SDK, where you build the UI from scratch.